`TaskStop` is the Claude Code tool that stops a running background task, identified by its ID. The tool also accepts an agent-team teammate or a named background agent, given by agent ID or name. If the ID matches no task, the error message lists the background agents that are running, each with its ID and description. That list includes agents that were spawned by another agent.